Claude Code server-managed settings, available on Claude for Teams and Claude for Enterprise, are entered as JSON in the claude.ai console. They support all settings available in `settings.json`, apart from a short list restricted to OS-level policy delivery. Hooks, environment variables and managed-only settings such as `allowManagedPermissionRulesOnly` are all included. A configuration containing just that managed-only setting looks like this:

```json
{
  "allowManagedPermissionRulesOnly": true
}
```